**Q: We have way more than 20 roles, but listing them for a connector returns only 20. How do I get the rest?**

Twenty is the default page size of the List Connector RBAC Roles endpoint in the beta Connectors API for Claude Enterprise organizations. The `limit` query parameter accepts 1 to 100. For further pages, take `next_page` from the response, which is a string or null, and send the string as `page` in the next request. The cursor is opaque, so pass it along unchanged.

```bash
curl "https://api.anthropic.com/v1/organizations/connectors/$CONNECTOR_ID/rbac_roles?limit=100&page=$NEXT_PAGE" \
    -H 'anthropic-version: 2026-10-21' \
    -H 'anthropic-beta: ce-connectors-2026-09-16' \
    -H "Authorization: Bearer $ANTHROPIC_API_KEY"
```

Here `$NEXT_PAGE` holds the previous response's `next_page` value; omit `page` on the first request.